**`tool_choice` has "tool" in the name, so surely changing it invalidates the cached tools on the Claude API?**

It doesn't. A `tool_choice` change sits in the lowest of the three prompt-cache tiers: the tools cache and the system cache both survive, and only the messages cache is lost. Changes to images and to message content have the same effect. You can therefore set `tool_choice` per request and keep the cached tools and system prompt. The setting isn't free in a long conversation, though, because the messages cache is invalidated when it changes. What does wipe the tools cache is a change to the definitions themselves, meaning adding, removing or reordering top-level tools, or a model switch.